A procurement analyst at a large manufacturer is reviewing the amount that her company has committed to spend with Anthropic. The security team wants a partner product from Tanium, and she asks whether that commitment can count toward it.

It may, under two conditions. According to Anthropic's changelog entry of November 4, 2026, eligible enterprise customers can apply a portion of their committed Anthropic spend toward partner agents and products in Claude Marketplace, where teams find partner tools and services to get more from Claude. First, the option is for eligible enterprise customers, so the analyst needs to confirm that her company qualifies. Second, it covers a portion of the committed spend, so she should not plan on redirecting the whole commitment. Tanium was among the new security listings in that announcement, with Chainguard, Checkmarx, Cyera, and Rubrik.